Suppose a Claude Platform vendor's customer wants both zero data retention (ZDR) and Enterprise Frontier Safeguards. Two processes are involved: Enterprise Frontier Safeguards has its own onboarding, and ZDR comes through the customer's direct application to Anthropic. Three other situations call for a check before starting. A vendor that checks and marks eligible customers itself takes a different route entirely. Using a cloud platform, or having end users who can't direct or prompt the model, means reading separate guidance before using the end-customer ZDR application path.